# Decision guide: OIDC or SAML for Claude for Government single sign-on

Members of a Claude for Government tenant sign in through their agency's identity provider, for example Okta, ADFS or Microsoft Entra. That provider must support OpenID Connect (OIDC) or SAML 2.0. With either protocol, a tenant administrator registers Claude for Government as an application in the provider and then fills in the provider's connection details on the Identity and access page.

**If the provider supports OIDC,** the **OIDC** tab needs the provider's endpoints and two credentials. The **Client ID** is the application ID assigned when the app was registered. The **Client secret** is the secret the provider generated for that application; it is kept securely and is not shown again after saving.

**If the provider uses SAML,** use the **SAML** tab. Some providers request details beyond the basic registration values, and these are listed under **More values your IdP may ask for**. The **SP metadata URL** is not displayed at first. It appears next to those values after the SAML connection has been saved.

**If the provider supports both,** pick one, since only a single protocol is active at a time. Saving the OIDC form replaces a SAML connection, and saving the SAML form replaces an OIDC one.

**Before switching,** keep in mind that a saved configuration takes effect immediately and covers every member, including the administrator who saved it. **Test sign-in** checks the new connection with that administrator's own account without signing them out. Should single sign-on fail, Primary Owners and tenant administrators can get in with the emailed sign-in link.